**How time limits work in the Anthropic Ruby SDK**

The Anthropic Ruby SDK, the `anthropic` gem for calling the Claude API, has two time settings. One bounds how long a request may take, and the other bounds how long a stream may stay silent.

The first is `timeout`, measured in seconds. Left unset, it gives a non-streaming request 10 minutes. A value on the client becomes the default for all requests, and a value in `request_options` applies to one call:

```ruby
anthropic = Anthropic::Client.new(timeout: 20)

anthropic.messages.create(
  max_tokens: 1024,
  messages: [{role: "user", content: "Hello, Claude"}],
  model: :"claude-opus-5-6",
  request_options: {timeout: 5}
)
```

The error for an expired request is `Anthropic::Errors::APITimeoutError`. Timeouts are among the failures that the SDK retries by default.

The second setting is `stream_idle_timeout`. Once a streaming response has begun, the SDK by default fails it when 5 minutes go by without any data. The option takes a number of seconds, or `nil` to remove the limit, and it can be placed on the client or in `request_options`, just like `timeout`.

The two settings meet on streaming calls. A `timeout` that you set yourself, in either location, also ends any stream whose running time exceeds it. With the client above, a call to `anthropic.messages.stream(...)` is cut off once it runs longer than 20 seconds, even when data is still arriving. The idle limit counts silence, while an explicit `timeout` counts duration.